**Q: Do Code of Conduct reports and security problems in MCP sit in the same multi-day queue as technical disputes?**

No, both have an immediate timeline. Technical disagreements get 5 business days in the escalation matrix of SEP-2148 (the MCP Contributor Ladder, created 2026-01-15), but these two issue types in the Model Context Protocol project are escalated right away.

Their routes differ from each other. A Code of Conduct violation goes first to a Community Moderator and second to a Core Maintainer. A security issue starts higher, going first to a Core Maintainer and second to a Lead Maintainer.